**`evaluated_permission` on custom tool events**

`evaluated_permission` is a field of `agent.custom_tool_use` events in Claude Managed Agents on Amazon Bedrock (beta), and it depends on how the agent's custom tools are configured. Set a `permission_policy` on at least one custom tool; if none has one, the events carry no such field. Java and PHP use the names `evaluatedPermission` and `permissionPolicy`, while C# and Go use `EvaluatedPermission` and `PermissionPolicy`.